**All our Claude Code developers live in one workspace, so a key limited to that workspace should cover their analytics, right?**

It won't. The Claude Code Analytics API is part of the Admin API, and it doesn't work with any key scoped to a single workspace, workspace keys included. Where your developers sit makes no difference.

Use one of these credentials instead:

- a Console Admin API key
- an access token with the `org:admin` scope
- a personal key or service account key scoped to the organization

A personal or service account key has the permissions of the user or service account that it belongs to, so consider what that owner is allowed to do when you choose one.